**Finding out whether a federation rule is archived, and by whom**

If a Claude API federation rule (beta) refuses to exchange external JWTs for access tokens, it may have been archived. An archived rule has a date-time in `archived_at`. To learn who did it, read the tagged `user_` or `svac_` ID in `archived_by_actor_id`. IDs of the same form identify the actor that made the rule and the actor that last changed it, and those appear in `created_by_actor_id` and `updated_by_actor_id` on the `BetaFederationRule` object.